**A coworker wants to wrap our Python plugin listing in a hand-written "fetch next page" loop. We have more than 20 plugins. Is it needed?**

Skip the extra loop. In the Anthropic Python SDK, iterating over the result of `client.organization.plugins.list` fetches further pages as needed, so a plain `for` loop continues past the first page:

```python
import anthropic

client = anthropic.Anthropic()

plugins = client.organization.plugins.list(owner_type="organization", limit=20)

for plugin in plugins:
    print(f"{plugin.id}: {plugin.name}")
```

Here `owner_type="organization"` restricts the output to organization-owned plugins and leaves out those in members' personal marketplaces. The method calls the Plugins API, which is for Claude Enterprise organizations only and needs an Enterprise Admin API key with the `read:plugins` scope.